On her Linux box, Ingrid masked the `gh` hosts file for Claude Code's sandboxed commands, and now GitHub calls carry only the placeholder. She also wants her PostgreSQL password file hidden.

The swap back to the real value happens only in the sandbox proxy. A `mask` entry in `sandbox.credentials.files` therefore needs `sandbox.network.tlsTerminate`, or `allowPlaintextInject` for plain-HTTP test networks. This belongs in her user settings, since project and local files lose their `mask` entries:

```json
{
  "sandbox": {
    "credentials": {
      "files": [
        { "path": "~/.pgpass", "mode": "deny" },
        { "path": "~/.config/gh/hosts.yml", "mode": "mask", "injectHosts": ["api.github.com"] }
      ]
    },
    "network": {
      "tlsTerminate": {},
      "allowedDomains": ["api.github.com"]
    }
  }
}
```

The first entry hides the password file. The second masks the hosts file and substitutes the real value on requests to `api.github.com`. On macOS the masked file would be unreadable instead.